**Q: For cost forecasting, what consult rate should I plug in for an advisor in Claude Managed Agents?**

No single rate is safe to assume. The executor is the model doing the task, and the advisor is the model it can ask for help. In Anthropic's runs of Chartography, a 100-question chart-reading benchmark, two executors had a Claude Fable 5.1 advisor configured and used it very differently.

Claude Opus 5 at low effort consulted the advisor on 88% of tasks in each of its two runs (August 30, 2026). Claude Opus 5.5 at `low` consulted it on 1 of 300 tasks across three runs (September 20, 2026). Since the rate ranged from most tasks to almost none, measure it with your own executor and tasks before forecasting.